**Q: Shortcut for changing modes in Claude Code? And do I have to restart the session?**

Press Shift+Tab. No restart is required, since the shortcut works at any time. Each press moves to the next mode in this order:

Auto → Manual → Accept edits → Plan

New terminal and VS Code sessions start in auto mode by default, where Claude works without routine prompts and a separate model, the classifier, checks actions such as shell commands and network requests. Manual comes next in the cycle, and it makes Claude ask before changing a file or running most commands. You'll know you've reached it when the status bar shows "manual mode on."